**Do I have to pass `limit`, a cursor and so on to get anything out of the Claude Code Analytics API, or can the request be smaller?**

A date and two headers are all that it takes. With cURL:

```bash
curl "https://api.anthropic.com/v1/organizations/usage_report/claude_code?starting_at=2025-09-08" \
  -H "anthropic-version: 2026-10-21" \
  -H "x-api-key: $ANTHROPIC_ADMIN_KEY"
```

The `starting_at` parameter picks the day, as a UTC date in YYYY-MM-DD format, and it is the only required parameter. The `anthropic-version` header is set to `2026-10-21`, and `x-api-key` carries your Admin API key, read here from the `ANTHROPIC_ADMIN_KEY` environment variable. Both `limit` and `page` are optional. Leaving `limit` out gives the default of 20 records per page.